# Questions about writing approval rules for Claude Fable 5.2

*Why does my agent refuse to delete even a scratch file?*
Look for the word "never". Claude Fable 5.2 takes an instruction containing it as absolute, so "never delete files" leaves no room for exceptions. If the model should keep responsibility over the action, write "ask for approval before deleting files", and state any exception outright.

*Can I just tell it to be more independent?*
An instruction to act more freely is too vague for Claude Fable 5.2. Name the routine steps that it may take without asking.

*The agent halts whenever something fails. What causes that?*
Inspect your validation steps. A rule like "stop and review at the first error" can block Claude Fable 5.2 from working autonomously. Remove stopping conditions that you don't need, or make them narrower.

*I didn't write these rules. Where did they come from?*
Earlier sessions can leave cautious instructions in memory, notes, and instruction files. Claude Fable 5.2 may follow them closely and seek approval unnecessarily, and in Anthropic's early testing this showed up mostly among multiple agents working together. Clear out entries once they stop being relevant, for instance an old "never retry".

*With fewer approval requests, what protects dangerous operations?*
Your own confirmation step does. Keep one for actions that are risky or can't be undone.

*Can I apply the edits to a running conversation?*
Use them in new conversations. On Claude Fable 5.2, resuming a stored conversation after changing `system`, `tools`, or an earlier message can fail the prefix check, which returns a 400 error.